The Claude Console and the classification recipe are two resources for a Claude ticket routing project:

- **Claude Console** (https://platform.claude.com/dashboard) is where you can start building and evaluating your workflow.
- **Classification recipe** (https://platform.claude.com/cookbook/capabilities-classification-guide) contains more example code and detailed eval guidance, where "eval" is short for evaluation of how well the classifier performs.